Claude Code lets enterprise teams build, debug and ship using natural language. It can be used from the terminal, an IDE (integrated development environment), Slack or the web. Anthropic presents it on its enterprise solutions page under the heading "Code faster across your enterprise stack" and says that "Claude Code works wherever your team does."